The `variants` array and `summary.best_variant` in a hillclimb/v2 `state.json` together fix two roles in the eval report. Whichever variant comes first in `variants` is treated as the baseline. `summary.best_variant` holds the id of the winner, and when that field is absent the last variant in the array is assumed to have won.

```json
{
  "variants": [{ "id": "baseline" }, { "id": "v1" }, { "id": "v2" }],
  "summary": { "best_variant": "v1" }
}
```